Developers on Amazon Bedrock, Claude Platform on AWS, Claude Models on Google Cloud (Anthropic managed), or the Claude API can all use Claude Managed Agents, and on every one of those platforms it is a beta. That includes listing, interrupting and archiving session threads, where individual agents do their work. The beta header that identifies this release is `managed-agents-2026-04-01`.